**IFS has decades of industrial data. How does it keep engineers from being buried in documentation when they use Claude?**

IFS relies on Skills, which Anthropic's customer story on IFS Nexus Black calls "Skills by Claude." Decades of industrial data bring complex context with them, and Skills helps IFS manage that context. The result, as the story describes it, is that engineers get information that is relevant and accurate without drowning in documentation. IFS is a global software company with four decades of experience in industries such as manufacturing, energy and aerospace, and IFS Nexus Black combines that industrial knowledge with AI specialists to build products such as Resolve, its AI assistant built on Claude.